**Our company runs Claude Desktop through our own inference provider. Did anything change recently about whether we can switch off Claude's memory?**

Yes. On Dec 10, 2026, Anthropic announced memory controls for Claude Desktop on third-party (3P). That name covers the setup you describe, where an organization sends Claude Desktop's inference through a provider that the organization configures. With that announcement, admins in those organizations gained the ability to turn off Claude's memory outside Code. The scope is stated as "outside Code," and the people given the control are admins. They apply it by adding `mcp__memory` to the `disabledBuiltinTools` setting, and the entry works in version 19.9903.0 and later of Claude Desktop on third-party (3P).